# Questions about marketplace lists in permission policies

These answers cover Claude Desktop 3P managed with the Enterprise Admin Console. A permission policy holds one group's settings, and its **Plugin marketplaces** list has a checkbox named **Also include the organization’s marketplaces**.

**What does the group get when the checkbox is cleared?**
Only the marketplaces listed in the policy. The organization-wide list is not added.

**Why did marketplaces appear in my policy when I cleared it?**
Clearing the checkbox on an empty list makes the console fill that list with copies of the organization-wide marketplaces. Delete the ones the group isn't supposed to have.

**A marketplace is in the policy and in the organization-wide list. Which settings apply?**
The policy's. For that reason, a duplicate belongs in the policy only if the group needs that marketplace configured differently.

**My policy is full of copies, and the group should simply have everything. How do I clean up?**
One update does it. Select **Also include the organization’s marketplaces**, delete the copied entries from the policy's list, and click **Save changes**.

**A user has two policies that both set marketplaces. Which one decides?**
The highest-ranked policy that sets **Plugin marketplaces**. If its checkbox is cleared, the user gets only that policy's marketplaces. If it is selected, the user gets that policy's marketplaces, then those of each lower-ranked policy whose checkbox is also selected, then the organization-wide ones.

**How is rank set?**
By position. Policies rank in the order displayed on the **Permission policies** page, under **Organization settings > People**, and an administrator drags them to reorder.